**What do subagents do for Claude, and do they measurably help?**

Subagents let Claude fork into a fresh context window to isolate work on a specific task. Anthropic's April 2026 article on agent harness design listed them among the ways to let Claude manage its own context, alongside skills and context editing, and said Claude was getting better at knowing when to fork.

The article gave one measurement. With Opus 4.6, the ability to spawn subagents improved results on BrowseComp, a benchmark that tests agents' ability to browse the web, by 2.8% over the best single-agent runs.